Anthropic's guide "Building Effective AI Agents" pairs its case for agents with a caution. It says that AI agents open up countless possibilities for organizations of every size and sector, and then adds that implementing them requires careful consideration of three things: architecture patterns, cost management and operational governance.